**Exposing only chosen tools from a remote MCP server to Claude**

To let Claude use a single tool from a remote Model Context Protocol (MCP) server, disable tools by default and enable the wanted one by name. This allowlist pattern, along with denylisting and individual tool settings, is available in the `mcp-client-2025-11-20` beta version of the MCP connector. The settings are written in the request's `tools` array, not in the `mcp_servers` entry, inside an object called an MCPToolset whose `mcp_server_name` matches the server's `name`.

```json
{
  "type": "mcp_toolset",
  "mcp_server_name": "example-mcp",
  "default_config": { "enabled": false },
  "configs": {
    "tool1": { "enabled": true }
  }
}
```